**A relayed chat message is written by someone else**

Your application may forward a customer's words to a Claude Managed Agents (beta) session, and those words can direct the agent to call a powerful tool, meaning one that runs commands, writes, sends data or uses a credential. The same risk comes with an uploaded file, an email, a ticket, a webpage, a search result, a file in a repository, an MCP server's response, or a custom tool's result containing outside text. An outsider can author each of them, so the agent's tools and credentials need a check. All of this material is called untrusted input.